**Annotated listing: resuming a Managed Agents stream after a dropped connection (PHP SDK)**

The listing below picks up a running Claude Managed Agents session from PHP, using the SDK's `$client->beta` namespace. Numbered comments match the notes that follow.

```php
$streamingClient = new GuzzleHttp\Client(['stream' => true]);          // (1)
$stream = $client->beta->sessions->events->streamStream(               // (2)
    $session->id,
    requestOptions: ['transporter' => $streamingClient],
);

$seenEventIds = [];
foreach ($client->beta->sessions->events->list($session->id)->pagingEachItem() as $event) {
    $seenEventIds[$event->id] = true;                                  // (3)
}

foreach ($stream as $event) {
    if (isset($seenEventIds[$event->id])) {
        continue;                                                      // (4)
    }
    $seenEventIds[$event->id] = true;
    // handle the event, including any call paused for your decision
    if ($event->type === 'session.status_idle' && $event->stopReason->type !== 'requires_action') {
        break;                                                         // (5)
    }
}
$stream->close();
```

1. A transporter is the HTTP client that carries the request. The default one is a buffered PSR-18 client, and it never returns on an open-ended event stream, so `streamStream()` gets a streaming Guzzle client. Other calls keep the default.
2. The stream opens before anything else. It carries only events that happen after it opens, and from this line onward it buffers them.
3. Past events come from the list call, and their IDs become array keys.
4. An event that occurs while the history is loading can appear in both places. Its ID identifies the duplicate, and the loop skips it. IDs of new live events are recorded as well.
5. Idle does not always mean finished. With the stop reason `requires_action` the session is waiting on your code, so the loop continues and answers each call at that call's own event. Any other stop reason ends the loop, and the stream is closed.

One duty lies outside the listing: a paused `ask` call found in the history with no confirmation and no result must still be answered.